**I've always assumed that making an AI agent collaborate with people limits how independent it can be. Does Asana see it that way too?**

No. Arnab Bose, Asana's Chief Product Officer, acknowledged in a Q&A with Anthropic about Asana AI Teammates that the market treats collaboration as a constraint on autonomy, and he said Asana considers that view backwards. His reasoning came from what Asana had observed: autonomous agents struggling with the work tasks they were given. He attributed the trouble to missing context, saying it was "not because the models aren't smart enough, but because the agents lack the context to execute well." Bose summed up the position in one sentence: "Collaboration is what makes real autonomy possible."